**`.claude/scheduled_tasks.json`**

`.claude/scheduled_tasks.json` is the project file where Claude Code stores a scheduled task you asked to keep across sessions, when feature-flag fetching is off. If the `.claude` directory or the file itself is a symlink, Claude Code returns an error. To run a saved task in a different folder, such as a new worktree, create the task again in that folder.